**Version support for the Claude Desktop restart keys**

`installedUpdateEnforcementEnabled` and `installedUpdateEnforcementHours` are the keys that turn on and time Claude Desktop's automatic restart into a newer installed version, in third-party (3P) deployments that set `disableAutoUpdates`. Add them only after devices have a version that supports them. An earlier version can show people a configuration warning at every launch. It can also reject the managed configuration that holds the keys and ignore the device's own configuration too.